The `content-creation` skill, part of Anthropic's marketing plugin in the knowledge-work-plugins repository, structures a social media post in four parts. The hook is a first line that grabs attention with a question, bold statement or number. The body holds 2-4 concise points or a short narrative. The call to action (CTA) tells the reader what to do next: comment, click, share or tag. The post also carries 3-5 relevant hashtags, a number the skill marks as platform-dependent.